**We're building browser automation with Claude into our product. Surely small things like cookie banners can be left to the agent?**

The README for Anthropic's `browser-use-demo` quickstart, in the `claude-quickstarts` repository, suggests otherwise. Among the precautions it asks developers to consider is having a human confirm any task that requires affirmative consent, and accepting cookies is one of its examples, along with executing financial transactions and agreeing to terms of service. The same precaution covers decisions that may result in meaningful real-world consequences. The README also has a request about the people who use your product: inform end users of the relevant risks and obtain their consent before you enable browser automation in your own products.